The network team at a commercial greenhouse grower blocks all outbound cluster traffic by default and sends web requests through a forward proxy. They ask the developer installing the Claude Enterprise MCP tunnel stack with Helm which exceptions to write beyond the tunnel pods.

Under default-deny egress, the chart's other pods need rules that the operator writes, matched by the `app.kubernetes.io/component` label.

Pods labeled `setup` need DNS, the Kubernetes API server, and one of two outbound paths: `api.anthropic.com` on port 443, or the forward proxy. Because the grower has a forward proxy, the team can choose that path.

Pods labeled `cert-renew` need less. Their rule allows DNS and the Kubernetes API server, with no entry for `api.anthropic.com` or the forward proxy.